**SDK-applied safeguards in the browser toolset**

Anthropic's Python and TypeScript SDKs apply three of the six safety steps for the beta browser toolset: the URL policy for `navigate`, the confinement of uploads and downloads, and the `confirm` gate on consequential actions. They do so through the policies and the callable that you pass in. The other three steps fall outside the SDK. Intercepting requests, setting egress policy on the container, and isolating the browser host belong to your driver (the code that operates the browser) and your deployment.